# Timeline: a quote's hours from estimate to job close

The quote-build skill in the Claude for Manufacturing plugin (anthropics/claude-plugins-official) carries machine-hour estimates through several stages.

**Stage 1: the sheet is filled in.** Each operation receives its own row inside the internal cost sheet's delimiters. Ten columns make up the row: Op, Work center / cell, Rung, Path, Cutting data basis, Setup h, Run min/pc, Other rungs, Variance drivers and Toolpath check. The last of these matters only for operations timed on the CAM path, where toolpaths are generated in Fusion and verified by geometry. It gives the result for that operation, and otherwise says "not run — feature path".

**Stage 2: the record is kept.** An operation record stays with the quote so that revisions can re-derive from it and estimate quality can be examined later. Per operation it stores the part, revision priced to, `op_seq`, work center, machine class, rung, path and cutting data basis. It also stores low, expected and high setup and run with units, the quantity breaks priced at, every source cited, the geometry estimate's `document_ref` and approval state, and the date derived.

**Stage 3: release.** A path A line, meaning one priced from text specifications without a drawing, may be released by the estimator at Gate 4 as a budgetary estimate. It cannot become firm through a release, an override or a Gate 3 approval. If asked, Claude is to say in one line that a firm quote needs a drawing, which returns to `rfq-to-quote` step 7 as path C2.

**Stage 4: the job closes.** The skill's hours-ladder reference considers the record sufficient for comparing estimates with actuals by part, revision and operation. It adds: "The comparison itself is not built yet."